A technical writer lets an assistant work with her documents through a local server that handles files, and she wants to narrow what that server can do on her machine.

Restricting Model Context Protocol (MCP) servers is a key use case of Anthropic Sandbox Runtime (`srt`). The change goes in `.mcp.json`. Unsandboxed, the filesystem MCP server has `"command": "npx"` and `"args": ["-y", "@modelcontextprotocol/server-filesystem"]`. To sandbox it, she sets `"command"` to `"srt"` and moves the original command to the front of the arguments:

```json
{
  "mcpServers": {
    "filesystem": {
      "command": "srt",
      "args": ["npx", "-y", "@modelcontextprotocol/server-filesystem"]
    }
  }
}
```

The server then starts through `srt`, which wraps it in the sandbox. The restrictions themselves are not written in `.mcp.json`; she configures them separately in `~/.srt-settings.json`.